On his first week at an investment firm, a new associate signs in to link Claude with the firm's document system and wonders what it will be able to see: everything the firm has stored, or only the folders he can open himself. Anthropic's guide "The AI investment firm" answers this where it discusses researching a team's archives with Claude Enterprise. Connectors are the links between Claude and systems such as internal document search. The guide explains that connectors each person signs in to use that person's existing permissions, so Claude reaches only the documents that person has access to. The statement is about connectors with an individual sign-in. Through such a connector, Claude working for this associate reaches the documents his own access covers and no others.